**Questions and answers: recurring analysis with Fullstory and Claude**

*Can Claude run Fullstory analysis on a schedule?*
Fullstory's connector listing on the Claude marketplace says it can. Since each answer links to the proof, the listing reasons, a user can assign Claude a standing job as a scheduled task. Its three suggestions are silent-failure watch, bug scoping and opportunity engine.

*What does the opportunity engine do?*
It is a weekly job. On Mondays Claude sets converters beside drop-offs, compares the two groups, and orders possible fixes by the number of users recovered.

*How many session replays can Claude review at once?*
Dozens in 1 run, according to the listing. The stated reason is that sessions load as compact structured data, and the stated purpose is to surface why users gave up.

*Which tools mention opportunities or sessions by name?*
Three refer to opportunities: `get_opportunities`, `get_opportunity` and `get_opportunity_stats`. Two refer to sessions: `get_funnel_sessions` and `get_multi_metric_sessions`.

*What other discovery and retrieval tools are listed?*
For discovery there are `discover_groups` and `discover_org_context`. The remaining retrieval tools shown are `get_dashboard`, `get_funnel`, `get_journey`, `get_managed_funnels`, `get_metric`, `get_pages` and `get_segment`.